**Public GitHub repo, `"auto_install"` set, nothing installs. Why?**

The entry most likely has no pin. Claude Desktop on 3P demands one before it installs automatically from a git repository on a public host, such as `github.com`, when the repository is public or the entry carries no credential. The same requirement covers any `url` marketplace on a public host. Until pinned, these plugin marketplaces act as `"available"`, so users have to install plugins themselves.

Put a full commit SHA in `ref`, or for a `url` source set `manifestSha256`:

```json
{
  "source": "github",
  "repo": "acme-corp/claude-plugins",
  "ref": "a1b2c3d4e5f6a7b8c9d0e1f2a3b4c5d6e7f8a9b0",
  "installationPreference": "auto_install"
}
```

The exception is four of Anthropic's own public marketplaces, which need no pin when their entry has no `ref`.